Sofia wrote a chat bot that announces when a coworker's personal Claude account finishes moving into the company organization. Now and then it posts "Welcome, None", because the name it expected was missing.

Her bot polls the Compliance API's `GET /v1/compliance/activities`. Two fields identify the person whose account is moving: `migrated_user_email` and `migrated_user_id`, a tagged ID such as `user_...`. On `account_migration_started`, both are always included. On `account_migration_completed` and `account_migration_failed`, they are optional and nullable, filled in only when known.

The fix is to save both values when the start record arrives, stored under its `account_migration_id`, the `amig_...` ID that the closing record shares. When a completion or failure lacks the email, the bot looks it up there. A failure may have no recorded start, so the bot also needs a generic message.